**Design sketch: a transcript pager for the Compliance API in Python**

A job that pages through session transcripts with the Claude Compliance API keeps a cursor, its saved position in the results. The function below covers the failures most relevant to paging and returns the action to take. It assumes lowercase header names.

```python
def on_failure(status, headers, body):
    code = body["error"].get("details", {}).get("error_code")
    if status == 429:
        return ("wait_keep_cursor", headers["retry-after"])
    if status in (502, 503, 504, 529):
        if headers.get("x-should-retry") == "false":
            return ("stop", None)
        return ("exponential_backoff", None)
    if code == "transcript_page_read_limit_exceeded":
        return ("do_not_resend", None)
    if code == "api_key_not_restricted_to_organization":
        return ("create_new_key", None)
    return ("handle_elsewhere", None)
```

**Rate limits.** On a 429 the cursor does not advance. The job waits the seconds given in `retry-after` and retries.

**Transient statuses.** Exponential backoff suits 502, 503, 504 and 529 unless `x-should-retry` is `false`. The sketch omits three exceptions to that rule: local sessions temporarily unavailable, a delete not run, and Security posture errors. A pager that reads local sessions has to add the first of these.

**Oversized pages.** Most 400s trace back to a rejected parameter or header, or to the API not being enabled. The local session messages endpoint, which serves sessions that run on users' machines as opposed to remote sessions in the cloud, can also return a 400 for a page of a very large session when all parameters are valid. Its code is `transcript_page_read_limit_exceeded`, and sending the identical request again is ruled out.

**Unrestricted keys.** The other coded 400 in the sketch, `api_key_not_restricted_to_organization`, is resolved by creating a new key.